# Design note: what Claude Tag does and what people do in escalation triage

When Claude Tag (Claude added to a channel as @Claude) triages a support team's escalations, the work is divided between Claude and the team's agents.

**Customer replies.** Writing falls to Claude and sending falls to a person. Claude can prepare a reply to the customer, but it never sends that reply in this workflow. Each draft sits in the escalation's thread, and it goes out when an agent has reviewed it and sent it from the team's support tool.

**Duplicates.** The Claude Academy example shows the same split. Claude pointed out a likely duplicate ticket and left the merge for an agent to carry out.

**Urgent cases.** In that example Claude also judged severity and brought in a person. Three related reports made an escalation a P1, the urgent level, so Claude mentioned the team's P1 contact.

**Seeing what is waiting.** Since drafts and merges wait for people, the team needs a view of the outstanding work. Claude can be asked for the queue at any time. It can summarize what was posted in the channel over any period and say which escalations still need a person.

**Controlling whether Claude joins in.** A team can have Claude reply only on request. With the Respond automatically setting off for the channel, Claude receives an escalation only if someone tags it in that escalation's thread. That state lasts until the setting is switched on again, which anyone in the channel can do.